**Pinning an alias for one Claude Code session on Amazon Bedrock**

For the length of one session, Claude Code on Amazon Bedrock can tie the `sonnet` or `opus` alias to a chosen version and omit the startup check on the default that version replaces. Existing pins on an alias aren't overridden. Starting on a bare alias like `opus` has no pinning effect, and neither does an unrecognized ID such as an application inference profile ARN. The trigger is launching on a specific Sonnet or Opus version, for example with `--model`:

```bash
claude --model us.anthropic.claude-opus-4-8
```